A new hire in finance can't find the onboarding docs and doesn't understand the product's billing codes. The two people who know are in meetings all day.

The Claude Tag guide for startups (November 13, 2026) notes that institutional knowledge at a startup often lives in people's heads, from the intricacies of product billing codes to where the onboarding docs are hosted. Its answer is a use case called "Company brain," and it says Claude Tag, which is Claude added to a Slack channel, has become that for many of the startups interviewed.

The new hire asks Claude in a channel such as #ask-anything. Claude cites where its answer came from, and it tags the owner when it isn't confident. Claude also keeps the knowledge current: when a thread reaches a decision, it can record that decision in the docs the same day, and it can flag docs that have gone stale.